Catching up on a GoHighLevel thread, replying by SMS, email or another channel, commenting for teammates, reusing saved templates, scheduling messages and exporting a period can all be done without leaving the chat with Claude. Each of these tasks begins by opening the GoHighLevel conversation in the chat, and any conversation can be opened this way. The MakeBox plugin that offers this on the Claude marketplace is called Conversations & SMS for GoHighLevel.